Nothing has to be configured to get reasoning from Claude Sonnet 5.6, Claude Opus 5.5 or Claude Opus 5.6, since these three Claude API models always think. Of four ways a Go request could treat thinking, two work and two fail. Omitting the setting works, and so does the equivalent adaptive form, `anthropic.ThinkingConfigParamUnion{OfAdaptive: &adaptive}`. Turning it off (`OfDisabled`) and giving it a token budget (`ThinkingConfigParamOfEnabled`) each produce a 400. The setting in question is the `Thinking` field of `MessageNewParams` in the Anthropic Go SDK.